`llm_call` and `extract_xml` are the two helper functions that the Python sample code in the December 2024 Claude Cookbook notebook "Basic workflows" imports from `util`, alongside `ThreadPoolExecutor` from `concurrent.futures`:

```python
from concurrent.futures import ThreadPoolExecutor

from util import extract_xml, llm_call
```

`llm_call` takes a prompt string and is used for every LLM call in the notebook's workflows. `extract_xml` takes a response text and a tag name, and is used to pull out the content of that XML tag. The code is a sample and is not production code.